Turning a Figma design into a complete web app is a task that Claude Code can perform once it has a connection to the design. Figma lies outside Claude Code, and the link comes from an open-source standard that connects AI applications to external systems. That standard is called MCP, which stands for Model Context Protocol.